**Q: Am I right that `flume-search` in the Flume plugin for Claude is meant for vinyl floors as well as tile, and for photo lookalikes too?**

That's right. The `flume-search` component of the Flume plugin for Claude is meant to be used when someone wants to buy, source or price ceramic or porcelain floor and wall tile, or vinyl flooring, for any project in the US. Its description names four vinyl types: LVT, LVP, SPC and WPC. Requests for tile or vinyl that looks like a photo are included as well. Asking Claude to source an LVP floor for a US project, or to find wall tile resembling a picture, both fall within its intended use.